MCP Apps, the Model Context Protocol (MCP) extension for interactive HTML interfaces that render in a chat, suit configuration tasks with many options. Setting up a deployment, for example, involves dozens of interdependent choices. An MCP App presents a form where the user sees all options at once, with validation and defaults. The form replaces a back-and-forth conversation of questions such as "Which region?", "What instance size?" and "Enable autoscaling?"